**Same request, new model: will it be accepted as is?**

*A careful newcomer:* Claude Haiku 5.5 accepted my request and then refused to answer it. Since it already passed once, can I assume Claude Sonnet 5.5 will take the identical parameters when my code retries?

*Answer:* No. Acceptance by `claude-haiku-5-5` tells you nothing binding about `claude-sonnet-5-5`. The model that receives a retried request validates it the way it validates any request, with no allowance for the earlier attempt. Before relying on your retry path, go through the settings in the request and confirm that each one fits the second model, changing those that don't. The Claude Platform guidance titled "Settings to change in your own retry" lists what to check.